**Reviewing a pull request for our SPIRE Server config before we connect it to the Claude API. What should I look for?**

Start with `jwt_issuer`. For Workload Identity Federation with Anthropic it must be set, and it must point at the public URL of SPIRE's OIDC Discovery Provider, the service that publishes your trust domain's signing keys. SPIRE Server writes that value into the `iss` claim of every JWT-SVID, the signed token a workload presents to Anthropic.

The relevant part of `server.conf` looks like this (it is not a complete deployment config):

```text
server {
    trust_domain         = "prod.example.com"
    jwt_issuer           = "https://oidc-discovery.prod.example.com"
    default_jwt_svid_ttl = "5m"
    # ...
}
```

Also check that `default_jwt_svid_ttl`, the default token lifetime, stays at or below the federation issuer's configured maximum, which is 1 hour by default.